Setting `speed` to `"fast"` turns on fast mode for an agent in Claude Managed Agents (beta). The key goes in the object form of the agent's `model` field, beside the model `id`, and is spelled `Speed` in the C# and Go SDKs. Two conditions come with it. The chosen model must be one that supports fast mode on Claude Managed Agents, and fast mode is billed at premium pricing. A `model` value that requests it for Claude Opus 5.5 looks like this:

```json
{"id": "claude-opus-5-5", "speed": "fast"}
```